For a board game rules helper, a hobbyist developer has written a long paragraph of prompt instructions begging Claude to say which rulebook page backs each ruling. He keeps rewording it and wants to delete it.

With search result blocks in the Claude Messages API, that paragraph is unnecessary. A `search_result` block carries a piece of his content plus a source and title. Once citations are enabled on the blocks, citing happens automatically and takes no special prompting. He simply sends the player's question. The citations show up on the response text blocks that draw on the rulebook content.

```json
{
  "type": "search_result",
  "source": "rules://movement",
  "title": "Movement Rules",
  "content": [{"type": "text", "text": "Ships move up to three spaces."}],
  "citations": {"enabled": true}
}
```

This holds whether the blocks arrive in a tool result or a user message. One exception: a prompt demanding only JSON might yield few or no citations.